A podcast host stitched together four generated clips for a promo and was puzzled that the narrator sounded like a different person in each one. She had made them with Kling 3 Pro through the QuickDesign CLI. The QuickDesign skill lists this as a known gotcha: Kling 3 Pro has no `audio_urls` continuity, so every segment generates a fresh voice. As a result, according to the skill, multi-segment Kling 3 Pro video is voice-incoherent unless an external pipeline of TTS (text-to-speech) plus lipsync is used. That leaves her two routes. She can produce the voice outside Kling with TTS and lipsync, or, for talking-script content, follow the skill's advice to use Seedance 2.0 R2V (reference-to-video) instead. The skill collects voice continuity strategies in `../references/voice-continuity.md`.